**What comes back after I create a scheduled deployment?**

*I expected a session ID to store, but the response from Claude Managed Agents has an ID beginning with `depl_`.*

That's the correct result. The create call (beta, header `managed-agents-2026-04-01`) returns a deployment object, and `depl_` is its ID prefix. Sessions get created later, when the cron schedule fires. The object includes `status`, `paused_reason` and a `schedule` holding `last_run_at` and `upcoming_runs_at`:

```json
{
  "id": "depl_01xyz",
  "status": "active",
  "paused_reason": null,
  "schedule": {
    "type": "cron",
    "expression": "0 20 * * 5",
    "timezone": "America/New_York",
    "last_run_at": null,
    "upcoming_runs_at": ["2026-05-09T00:00:00Z", "2026-05-16T00:00:00Z", "2026-05-23T00:00:00Z"]
  }
}
```

In this sample the deployment is `"active"`, and both `paused_reason` and `last_run_at` are `null`.